Anything runs Claude throughout its stack: in the core product-building agent, in subroutines within that agent, and in internal processes that improve development workflows. Anthropic's case study on the app-building startup adds that Anything uses Claude internally for agentic workflows across support, inbound sales and product feedback analysis, and for improving parts of the company's own codebase with Claude Code.